**Presets and connections in the @Claude configuration model**

@Claude is the agent that responds when someone tags `@Claude` in a connected chat surface, and it is backed by remote Claude Code sessions. The claude-tag-troubleshoot plugin, published in the GitHub repository anthropics/claude-tag-plugins, includes a reference skill named `config-guide` that explains how admins configure this agent. Two of its terms, preset and connection, concern the way @Claude is integrated with outside services.

A *preset* is a one-click integration template in the admin UI. A common integration needs several pieces: a credential, a network rule and, where applicable, MCP server entries. When an admin selects a preset, those pieces are created without the admin having to hand-author each one.

A *connection* is an authenticated link to an external service. The guide describes two kinds, and both relate to an identity profile, the configuration element that the admin chooses to carry the integration.

The first kind is OAuth-based, with Google Workspace as the guide's example. The admin is walked through the provider's consent flow, and the token that results is stored as a credential on the chosen identity profile.

The second kind is the MCP connection, which attaches an MCP server to sessions. After the server is attached, its tools become available in any session where that identity profile applies.

The two kinds therefore leave different results behind. An OAuth-based connection ends with a token held as a credential on the profile, and an MCP connection ends with a server whose tools sessions under that profile can use.